**Replies that fail for lack of credentials in a Code session**

A Code session in Claude Desktop on 3P that opens normally, then answers every message by reporting that Claude Code has no working credentials, is what a corporate launcher produces when it sets no credential. Sending a message in a Code session is thus the way to verify the launcher's credential, because startup alone succeeds without one. Other parts of Claude Desktop can look healthy meanwhile, since they bypass the launcher and rely on Claude Desktop's configured credential: session titles, the Claude tab, and the connection test.